**Evals for testing a Claude prompt many times**

An eval is a test that measures Claude's replies against goals you set. On Claude Platform, it is the way to test a prompt many times. This matters when judging XML tags, the angle-bracket labels around parts of a prompt: Claude's replies vary, so a single comparison of a prompt with tags and without tags is only a start.